The README for an open-source chess-analysis bot has a short section on what its hosted agent backend offers. A contributor proposes one sentence for it: "Both data programs are unavailable, unless you host it yourself." The bot uses cloud sandboxes in Claude Managed Agents (beta), and the sentence merges two statuses that differ.

Cloud sandboxes are listed as "Not eligible" for zero data retention (ZDR) and also "Not eligible" for HIPAA, so the first half is right. The exception belongs to one program only:

- **ZDR:** not eligible, except for self-hosted Managed Agents under Legacy ZDR.
- **HIPAA:** not eligible, and this applies to all Managed Agents sub-features.

The maintainer splits the sentence in two. The self-hosting exception, with its Legacy ZDR condition, goes on the ZDR line, and the HIPAA line carries no exception.